**Blocked writes to files that don't look like settings**

Hana, a platform engineer, starts Claude Code with a configuration file passed on the command line. Midway through the session she asks Claude to add an entry to that file. Claude Code refuses and says writes to settings files are blocked, which puzzles her because it isn't one of her settings files.

Her session has `permissions.blockWritesOutsideWorkingDirectories` turned on, the setting that blocks writes outside the working directories. While it is on, Claude Code treats some other files as settings files that Claude cannot write:

- A file passed to `--agents` or `--mcp-config`. The person running the session edits it by hand.
- The stored copy of server-managed settings and the files kept with it. An Owner has to change the setting in server-managed settings.

Hana's file came in through `--mcp-config`, so she opens it in her editor and adds the entry herself.